**Stopping an agent's account from counting as a person**

An agent that runs under its own user account can count as a person in Claude Approvals, and it can even be the one person that a protected file, such as `REVIEW.md`, needs. If that account shouldn't count, name the protected files in a rule's `paths`, mark the rule `nested: inherit`, and remove the login from its set:

```yaml
  - purpose: "Review instructions take a person other than the CI account."
    paths: ["REVIEW.md"]
    nested: inherit
    verdict: { claude: comments, seats: [{ count: 1, from: [humans, "!acme-ci"] }] }
```

The exclusion is the login with a `"!"` prefix, here `"!acme-ci"`.